Every quarter, the founder of a grant-writing assistant guesses how much Claude each nonprofit client will use and pads the subscription price to cover it. Heavy users cost him money, and light users complain that they overpay. Several clients have Claude organizations and would rather cover their own usage.

Linked billing is built for that arrangement. It is a feature powered by Claude Platform OAuth, and it lets a product's customers pay for the Claude usage in that product through their own Claude organization. Once a client has approved the assistant's app and the link is complete, Anthropic can bill the client's organization for requests that the assistant's back end makes for it. The client's organization has to be one that pays Anthropic directly.

Claude Platform OAuth is a beta service: endpoints, parameters, and behavior can change, and it might not suit production use.